Every quarter, an operations manager named Leila reports per-person Claude usage to her board. She tries to pull April through June in one request, ending at 23:59:59 on June 30 so that she stays out of July.

The Claude API's `GET /v1/organizations/analytics/user_usage_report` allows a range of at most 31 days, so the quarter takes several calls. The optional `ending_at` is exclusive, which makes midnight on the next month's first day the natural boundary:

```http
GET /v1/organizations/analytics/user_usage_report?starting_at=2026-06-01T00:00:00Z&ending_at=2026-07-01T00:00:00Z
```

Her 23:59:59 trick changes nothing, because a `starting_at` or `ending_at` in the last second of a minute counts as the start of the next minute. Left out, `ending_at` defaults to the earlier of now and `starting_at` + 31 days. This legacy report needs a Claude Enterprise plan and an API key with the `read:analytics` scope.